Reading traces from a printer company's support bot, a QA analyst notices that the main agent sometimes summarizes a customer's problem for the troubleshooting specialist and forgets to mention which device it concerns.

Anthropic's single-agent-loop-kit repository addresses this in step 4 of its skill, where a subagent is kept but called as a tool. The brief, meaning what the main agent sends to the subagent, becomes a set of required fields. Whatever the subagent cannot work without, such as the serial number or the order id, is a required parameter of the tool and is passed through as given. Free text is for the question only.

The kit states the reason directly: "A fact that lives in a free-text brief is a fact the main agent can leave out."